**Briefing: Questions About the Salesforce Development Plugin**

*What does the plugin's developer tier mean?*
Salesforce Development is listed in the Claude marketplace as Verified. Plugins in that tier come from developers whose identity Anthropic has verified.

*How does a user find out what to do next?*
The `/discover` command shows what's-next nudges, ranked, across the plugin's six-stage journey. The same command can instead run org feature detection on demand, or locate a plugin that is not yet installed and that matches a specific task.

*How are additional plugins installed?*
That is the job of `/plugin-install`. It handles exactly one uninstalled plugin-catalog entry, confirming and then installing it. The alternative outcome is a recorded, explicit decline.

*Can the model submit a satisfaction rating on its own?*
No. The `/feedback` command is manual-only and is never dispatched by the model. When a user runs it, a quick 1-5 satisfaction rating is recorded as local usage telemetry.

*At which moments do the plugin's hooks run?*
Hooks are tied to events, and the plugin covers six. `SessionStart` runs as a session begins and `SessionEnd` as it closes. `PreToolUse` comes before a tool call, `PostToolUse` comes after one, and `PostToolUseFailure` follows a tool call that fails. The sixth, `Stop`, runs once Claude has finished responding.